Prompt caching is the Claude API feature for content that repeats from call to call. Typical candidates are a large system prompt, a document, or the history of a conversation. Once a portion of the prompt has been processed and stored, later requests read it from cache instead of having it processed again. Those reads are billed at a fraction of the standard input price, with the exact fraction depending on the model. Latency falls along with cost.